**How many tools ship with the DHS MCP on the Claude marketplace, and which are the list ones?**

The Demographic and Health Surveys (DHS) MCP, which queries the DHS Program's public aggregate-indicator API, provides 14 tools. Nine of them are listing tools whose names start with `list_dhs_`:

- `list_dhs_countries`
- `list_dhs_surveys`
- `list_dhs_indicators`
- `list_dhs_tags`
- `list_dhs_survey_characteristics`
- `list_dhs_datasets`
- `list_dhs_publications`
- `list_dhs_geometry`
- `list_dhs_data_updates`

The remaining five tools have names that begin with `search_`, `get_` or `resolve_`.